Amazon Bedrock or a model gateway may refuse or throttle requests that ask for 128,000 output tokens. If that happens with `claude-opus-4-6` or `claude-opus-4-7` on a self-hosted Claude Managed Agents deployment upgrading from 0.16.0 or earlier, reduce the value for those models to 64,000. The entry is `max_tokens: 64000`, and it goes under `models.settings`.